Handling the messy reality of software development means adjusting to discoveries, recovering after failures and keeping a coherent state over a complex project. Long-running agents are forecast to do these things while planning, iterating and refining across dozens of work sessions, as their working periods stretch from minutes to days or weeks and humans check in periodically. Anthropic makes this prediction in its 2026 Agentic Coding Trends Report.